A developer who wants to know whether the grader has accepted an agent's work in Claude Managed Agents (beta) can listen or can poll. Listening means following the session's event stream until the grader reports on an iteration, which arrives as `span.outcome_evaluation_end`. Polling means fetching the session again and reading its evaluation results, which are held in `outcome_evaluations`. Both apply to sessions running an outcome, the rubric-graded goal that a `user.define_outcome` event sets.